Hand adaptation of the Claude for commerce reference, Anthropic's open-source blueprint for shopping and merchant agents, is the alternative to its Claude Code plugin. It consists of three steps:

1. Implement the shopping or merchant backend interface, through which the agent reaches your systems, over your own services.
2. Use the configuration flags to switch off systems you don't have, which makes their tools and prompt lines drop out.
3. Set your brand name, assistant name, and voice.